**Q: We just ran setup for the Claude for Manufacturing plugin, and I'd like to walk a teammate through the setup summary. Will our labor rate be sitting there in plain view?**

It should not be. The plugin's audience rule bars commercial rate values from the readable setup summary, and also from customer-facing artifacts, the config profile page, the gaps list, sample data and logs. The setup summary and the config profile page show three things for each rate: its state, who gave it and the date. A line reads like the example in the plugin's `secret-config.md`: "labor rate: confirmed, given by Pat Doyle on 2026-10-02". A teammate can see that the rate is confirmed and who supplied it, while the number is left off the page.